# Onboarding checklist: starter projects for the Claude API in TypeScript, C#, Go and Java

Use the list for your language to go from nothing to a project with the Anthropic SDK installed.

**TypeScript**
- In a new directory, run `npm init -y` and then `npm pkg set type=module`.
- Install the SDK with `npm install @anthropic-ai/sdk`.
- Write `quickstart.ts` and start it with `npx tsx quickstart.ts`.

**C#**
- Generate a console project with `dotnet new console -n ClaudeQuickstart`, then run `cd ClaudeQuickstart`.
- Add the package with `dotnet add package Anthropic`.
- Replace the contents of `Program.cs` and start it with `dotnet run`.

**Go**
- Create the module with `go mod init claude-quickstart`.
- Fetch the SDK with `go get github.com/anthropics/anthropic-sdk-go/v2`, and keep the `/v2` ending in the import as well.
- Write `main.go` and start it with `go run .`.

**Java**
- Confirm that a JDK of version 25 or later is installed and that Gradle or Maven is on your `PATH`.
- Look up the current version of `com.anthropic:anthropic-java` on Maven Central. The Claude API quickstart uses 3.27.0.
- Maven users declare a dependency in `pom.xml` with groupId `com.anthropic` and artifactId `anthropic-java`, and set `maven.compiler.release` to 25.
- Gradle users write `build.gradle.kts` with the `application` plugin, the `mavenCentral()` repository, a toolchain set to `JavaLanguageVersion.of(25)`, the dependency `implementation("com.anthropic:anthropic-java:3.27.0")`, and `mainClass = "QuickStart"`.
- Save the program as `QuickStart.java` in the Java source directory, which is usually `src/main/java/`.

In these starter projects, TypeScript, C# and Go add the SDK with a terminal command. Java declares it in a build file, and it is the only one of the four where you write the version number by hand.